Elena, a marine biologist, had Claude build an agent, an AI that works toward a goal on its own, to send her a briefing on her field every Monday. When a labmate asks what it does between starting and delivering, she can't say. The final exercise step in lesson 29 of the Claude Academy course AI Fluency for Scientists (beta) closes that gap. In the chat where the agent was built, she asks Claude:

```
Now make a diagram to help me understand the workflow that the agent will follow, broken down into granular steps, with an input and an output at every step.
```

The request specifies small steps and an input and output for each one, so Elena can trace what goes into every stage and what comes out.